**Cheaper and higher-scoring at once: how that can happen**

Lower cost and a better score can arrive together when the model doing the work finishes in fewer tokens. More capable Claude models often do, and turning their effort down trims spending further. How large the saving will be cannot be predicted from earlier results, since only its direction has been measured. The evidence also has boundaries: list prices, tasks of ordinary size, and particular benchmarks. Practitioners should treat this "stronger model at lower effort" pattern as a hypothesis that their application's eval must confirm.